**Design note: what a per-session `model` override discards in Claude Managed Agents**

The `agent_with_overrides` form of the `agent` parameter replaces parts of an agent's configuration for one session. It accepts the agent's `id`, optionally a `version` (the latest is used if none is given), and any combination of `model`, `system`, `tools`, `mcp_servers` and `skills`. Its purpose is to let a caller test another model or add a tool while leaving the agent's version history alone.

Replacement is always whole. Nothing supplied in an override is merged with the stored value: granting one extra tool, for instance, means sending a `tools` list that holds the existing tools as well as the new one. The same rule covers the `model` object, which can hold more than a model ID. Two of its settings are easy to lose.

**Effort.** The agent's own `effort` does not follow into the override. A `model` override with no `effort` runs at the default effort level of the model it names. A specific level has to be set inside the override's `model` object, and the request returns a 400 error if the model doesn't support that level.

**Inference geo.** An agent can pin its inference geo with `inference_geo` in its `model` object. An `inference_geo` placed in the override takes effect, and at session create it is checked against the workspace's `allowed_inference_geos`. An override that leaves `inference_geo` out removes the agent's pin for that session, which then follows the workspace's default inference geo.

A service that swaps models per session should restate both settings in the override whenever it wants to keep them.